An accountant asks Claude to replace last month's budget workbook in SharePoint with a revised version, and the request is refused. He checks with IT, who say they never told Claude to avoid any labels.

The refusal comes from a built-in rule of Claude Desktop's local Microsoft 365 connector. The workbook carries a Microsoft Purview sensitivity label, and the connector won't overwrite a Word, Excel, PowerPoint, PDF, or MP4 file that Microsoft reports as labeled. The reason is that replacing the file's content could strip the label from it.

This rule is separate from the optional `sensitivityLabels` list, which administrators use to block Claude from content with chosen labels. The overwrite refusal holds whether or not such a list exists, so no change to that list would let Claude overwrite his labeled workbook.